**Could someone show a Python example that prints December's Claude Enterprise cost per cost code, including work outside projects?**

Set `ANTHROPIC_API_KEY` to your Analytics API key, then call the Usage and Cost Analytics API through the Python SDK:

```python
import anthropic

client = anthropic.Anthropic()

rows = client.beta.organization.analytics.cost.list(
    starting_at="2026-12-01T00:00:00Z",
    ending_at="2027-01-01T00:00:00Z",
    group_by=["tags.claude_apps[cost_code]"],
    limit=1000,
)

for row in rows:
    tags = row.group.tags or {}
    cost_code = tags.get("claude_apps", {}).get("cost_code")
    print(f"{cost_code}: {row.cost.amount} cents")
```

The range covers December 2026. Each row's tag value is read from `row.group.tags` under `claude_apps`, and `row.cost.amount` holds the cost in cents. Swap `cost_code` for your tag key in both the grouping and the lookup, leaving `claude_apps` alone. The totals span projects, chats, and Claude Code and Cowork sessions. This report is in beta for eligible Claude Enterprise organizations.